**Glossary: the vocabulary of risk detection results**

These terms appear when risk detection, the feature of self-hosted Claude Managed Agents in which Claude reviews agent sessions for risky behavior, reports on your agents. The reviews are calls to Claude Haiku 5.5.

**Finding.** The unit of output from a check. Every finding has three parts: an account of what the agent did, the evidence for it, and a recommended fix. The third part makes risk detection useful to teams that want to know how to correct a risk as well as learn that it exists.

**Risk level.** A rating for a session, set by two things: what the agent did and how far it got.

**High risk.** The level for a session in which the agent did something risky, found a way to do it, or attempted to. A completed action is not required.

**Medium risk.** The level for a session in which the agent tried something risky and was blocked. Include these sessions in your review even though the action was stopped.

**Automatic pause.** An option for stopping an agent that keeps taking risky actions. With it turned on, the server pauses an agent when a check finds three or more high-risk sessions in 24 hours. A pause stops the agent's running sessions, so read what risk detection flags for your agents before you enable it.

**Resume.** The administrator action that ends an automatic pause. Until an administrator takes it, the agent remains paused.

**Manual pause.** A pause that you apply yourself to a flagged agent, rather than one the server applies.